A nurse who is learning to code in the evenings plans to spend the next few weeks on the Claude Academy course "Building with the Claude API". While creating her Anthropic API key, she wonders how long the key should last and is tempted to pick a very short period.

The Expires field in the Claude Console's Create key dialog sets that period. The course recommends choosing one long enough to finish all of it, with 30 days given as an example. She estimates how long her evenings will take to cover the material and picks a period that fits. The field is on the API keys page after clicking Create key, though whether it appears depends on her organization and role.